Drafting launch notes for an internal analyst tool, Marisol wants to write that users can watch the agent's reasoning unfold word by word. Her engineers built the tool from the assistant-ui × Claude Managed Agents quickstart in the anthropics/claude-quickstarts repository, and the chat does show a "thinking" indicator.

She should cut that line. According to the quickstart's README, the session event `agent.thinking` is a progress signal that carries no reasoning text in the current API. The app renders it as an empty reasoning part, so assistant-ui's chain-of-thought group shows "thinking" activity without the app inventing content. The README's warning is direct: "Don't promise streamed reasoning text; the API doesn't send it." Marisol can accurately say that the chat shows when the agent is thinking.